The Claude icon of the Claude Code VS Code extension has two locations: the top right of the editor and the Activity Bar on the left. The one in the editor carries a condition, which is that it appears while a file is open. If that icon isn't visible, opening a file is one of the checks to try.